**Four plausible shortcuts that a Claude latency search rejects**

When many speed changes to a Claude API workload are compared on an eval, several shortcuts look sensible. In what follows, a configuration is one choice of model, effort level and thinking setting, and the baseline is the setup running today.

*"Pick the model first, then tune effort."* The three settings form one space and are swept together. A larger model at lower effort can beat a smaller model at higher effort on both axes, and the reverse can happen too. Fixing the model first hides such results.

*"Only smaller models are worth testing for speed."* The sweep covers current-generation models above the one in use as well as below it. Older models are the exception: they join only if the project runs one now or the user requests them.

*"If the screening round is full, cut whatever has the highest list price."* The quick first pass, a screening round on a subset of tasks, may be unable to hold every configuration. Those put off are the ones with the highest measured cost and seconds per task. List price never decides it. Every model also keeps its default-settings configuration in the pass, so that none is left out whole.

*"We already know the baseline's numbers, so skip it to save money."* The baseline runs side by side with the candidates in every pass and is never dropped. On a small budget, the slice of tasks shrinks instead. The other saving is in the order of work: begin with whatever makes later runs cheaper, such as caching where input tokens dominate the cost of a run.